**`between_tools` and `disabled` thinking types in the Anthropic C# SDK**

`between_tools` is a thinking type that the Anthropic C# SDK added in version 12.51.0 (2026-09-28). Its appearance in model capabilities was a separate, later change: version 12.58.0 (2026-10-15) added it to the thinking types listed there. `disabled` is another value among the thinking types in model capabilities, and version 12.54.0 (2026-10-07) added it.